An accountant has been returning to the same agent conversation every week for over a month to build up a working folder of reconciliations. One morning the chat history is intact, but the folder and the installed tools are gone.

When a Claude Managed Agents session goes idle, its sandbox is checkpointed, including the filesystem, installed packages and files. Sending a `user.message` resumes it from that checkpoint. However, sandbox state is kept for 30 days counted from when the sandbox was created, and activity does not extend that window. His weekly visits did not reset the clock. After the 30 days, a resumed session starts from a fresh sandbox, while conversation history is kept until deleted.

To avoid a repeat, he should have the agent write anything that matters to outputs.